The guideline-generation skill belongs to Brand Voice, a partner-built plugin that Tribe AI made for Claude Cowork. It is published in the anthropics/knowledge-work-plugins GitHub repository at `partner-built/brand-voice/skills/guideline-generation/SKILL.md`. The skill generates LLM-ready brand voice guidelines from source materials, transforming raw inputs into guidelines that are structured and enforceable. Its output carries confidence scoring and a set of open questions.